**Q: I work on an old, sprawling codebase. What does Brendan MacLean recommend for getting domain knowledge into Claude Code?**

He recommends investing in a library of skills. Brendan MacLean is the principal developer of Skyline, the open source protein analysis software from the University of Washington's MacCoss Lab, and his advice to developers on legacy codebases is to use skills to encode domain knowledge that any Claude instance can load. Skills are an open format for giving agents capabilities and expertise. In his setup, the CLAUDE.md file at the root of the context repository handles environment setup and points Claude to documentation, while the expertise itself lives in the skills. The advice draws on 17 years of onboarding developers and more than a year of applying the same method to Claude Code.